**Briefing: the Peec AI plugin in the Claude marketplace**

**What it is.** Peec AI is a plugin listed in the Claude marketplace on claude.com. Its listing carries an "Add to Claude" link and sums up the plugin in one line: "Analyze your brand's visibility across LLMs." LLMs are large language models.

**What it is said to do.** The longer description on the listing says that Peec AI lets a user monitor and analyze a brand's visibility across AI search engines. It names three things to track, which are visibility, sentiment and share of voice, and it adds that a user can compare them to competitors. These are the listing's own claims about the plugin.

**What it supplies.** Eight tools appear on the Peec AI listing, in this order:

1. `list_projects`
2. `list_brands`
3. `list_prompts`
4. `list_topics`
5. `list_tags`
6. `get_brand_report`
7. `get_domain_report`
8. `get_url_report`

**Points to retain.** The subject of the analysis is a brand. The setting is described in two ways on the same listing: the short tagline speaks of LLMs, and the fuller description speaks of AI search engines. The measures named are visibility, sentiment and share of voice, with competitors as the point of comparison. The plugin's page is at https://claude.com/marketplace/plugins/peec-ai.